`workflows: {"type": "disabled"}` turns dynamic workflows off on a Claude Managed Agents (beta) agent of type `multiagent_20261001`, where they are otherwise on by default. Use it when the user has said not to use workflows or has asked to keep the agent's cost down.

```json
"workflows": {"type": "disabled"}
```

The off state persists through later updates that omit `workflows`. Sending `workflows: null` in an update is different from omitting it: null enables workflow runs again.